Priya, a data engineer, once signed in to a Claude add-in through her company's Amazon Bedrock setup. Today she opens the Claude sidebar in Google Sheets and gets the message "Claude for Google Workspace needs a Claude account".

The message appears when someone previously signed in to a Claude add-in with an API key, Amazon Bedrock, Google Vertex AI, or a gateway. Claude for Google Workspace, which is in beta for Pro, Max, Ultra, Team, and Enterprise plans, supports only Claude account sign-in. API keys and cloud-provider sign-in are not supported in the Google extension, even though Claude for Microsoft 365 supports those third-party platforms. Priya has to sign in to the sidebar with her Claude account. If her organization uses SSO (single sign-on) for Claude, that works as well.